**Test plan: failure paths of an advisor tool integration**

Scope: a service that calls the Claude API with the advisor tool (beta, server-side). The executor is the request's top-level `model`; the advisor is the `model` in the tool entry, and its outcome arrives in an `advisor_tool_result` block. Each case below names a condition and the signal the service must handle.

**Case 1: advisor weaker than executor.** Send `claude-opus-5-5` as executor and `claude-sonnet-5` as advisor. That pair is invalid, since an advisor must be at least as capable as its executor. Expect `400 invalid_request_error`.

**Case 2: retention requirement unmet.** From an organization that doesn't meet the data retention requirement, name an advisor that requires retention, such as Claude Opus 5.6 (`claude-opus-5-6`). Expect the same `400 invalid_request_error`, even with a valid pairing. The service's error message should mention both possible causes.

**Case 3: too many consultations.** Use this entry with a task that leads the executor to ask for advice more than once in a request:

```json
{"type": "advisor_20260301", "name": "advisor", "model": "claude-opus-5-5", "max_uses": 1}
```

The cap is counted per request. Once it is exceeded, expect the block's `content` to equal `{"type": "advisor_tool_result_error", "error_code": "max_uses_exceeded"}`. Assert that the parser treats this as one of the content union's members and doesn't read it as advice.

**Case 4: advice hits its length cap.** Set a low `max_tokens` in the tool entry and ask for a long plan. When a call reaches the cap, expect `stop_reason: "max_tokens"` on the advisor result block. In this case the executor receives the advice followed by a truncation note.